**We run Claude through Claude Platform on AWS. I was told Managed Agents webhooks only exist on the direct Claude API. True?**

That's mistaken. Webhooks for Claude Managed Agents are offered on the Claude API and on Claude Platform on AWS, and they are in beta on both. The beta header is `managed-agents-2026-04-01`.

Check the data retention terms before you build on them. The feature is not eligible for zero data retention (ZDR), with one exception: self-hosted Managed Agents under Legacy ZDR. Sessions are stateful resources, which means their transcripts persist until you delete them.